Twice the price per token sounded like a closed question to the developer of a tool that upgrades outdated dependencies and repairs whatever breaks. Each of Claude Opus 5.5's token prices, cache reads included, is double Claude Sonnet 5.5's, so only Sonnet made his shortlist.

On Claude Platform, a shortlist should include a stronger model at lower effort, the setting that trades cost against intelligence. On Anthropic's SWE-bench Pro subset, a coding benchmark whose scores are not comparable to the public leaderboard, Opus 5.5 at `low` solved 87.4% of tasks for $0.12 USD per solved task. Sonnet 5.5 at its default, `high`, solved 87.6% for $0.11 USD. The solve rates match within run-to-run noise, and Opus 5.5 cost only about 7% more per solved task.

He adds Opus 5.5 at `low` and prices both on his own repositories, per completed upgrade.